**Newbie question on Claude Managed Agents: my agent only refactors code. What stops it from searching the web if my environment is `unrestricted`?**

The environment won't. Only `limited` networking constrains `web_search` and `web_fetch`, through its `allowed_hosts` list. `unrestricted` networking does not limit these tools, and neither do self-hosted environments, where tool execution such as `bash` and file operations happens in a container you control. Both web tools run on Anthropic's servers.

The control to use is on the agent. Set `enabled: false` on each tool's `configs` entry in the agent toolset. The recommended practice is to keep `web_search` and `web_fetch` turned off unless the job needs the web, so an agent that only edits code should have both disabled.